Validating its citations before a human does the final review is one condition a model must meet, working within the CoCounsel Legal legal AI system. Three more go with it: keeping the thread over long chains of tool calls through good context management, involving a person in developing the work product rather than producing a one-shot answer, and freeing time for work there was no bandwidth for before. Anthropic's July 8, 2026 article attributes this four-part trust test to CTO Joel Hron's team at Thomson Reuters.